**Q: I wrapped my Anthropic C# SDK calls in `catch (AnthropicException)`. That handles client-side timeouts and cancellation too, doesn't it?**

It doesn't. `AnthropicException` is the base of what the SDK throws on its own behalf, but several conditions are deliberately kept outside that family:

- Cancellation and client-side timeouts surface as `OperationCanceledException` or `TaskCanceledException`.
- Argument errors at public entry points are `ArgumentNullException` or `ArgumentException`.
- Operations that a platform client can't offer throw `NotSupportedException`.

To handle a timeout or cancellation, add a separate clause:

```csharp
try
{
    var message = await client.Messages.Create(parameters);
}
catch (AnthropicException e) { Console.WriteLine(e); }
catch (TaskCanceledException e) { Console.WriteLine(e); }
catch (OperationCanceledException e) { Console.WriteLine(e); }
```

Here `client` is an `AnthropicClient` and `parameters` is a `MessageCreateParams`.